**Seeing what Claude did in the iOS Simulator**

Priya leads a small iPhone team. Her developers let Claude tap through builds in Claude Desktop, and she has been asking them to note by hand what Claude pressed. She wants those actions in the logging backend that the team already uses.

Claude Code's OpenTelemetry export covers this. With telemetry on (`CLAUDE_CODE_ENABLE_TELEMETRY=1`) and a logs exporter configured (such as `OTEL_LOGS_EXPORTER=otlp`), Claude Code sends the event `claude_code.host.mobile_simulator.action`. It records an action that Claude Desktop's built-in iOS Simulator tools handled, such as a tap that Claude requested. Its `event.name` attribute is `"host.mobile_simulator.action"`.

Two limits apply. The event requires Claude Code v2.1.213 or later. It is also not a complete list of attempts, because some simulator tool calls, such as those that Claude Code rejects, don't send it.